GC AI, a platform for in-house legal teams, continuously evaluates leading models on real legal tasks. The tasks span research questions, contract analysis, legal drafting, and structured explanations. According to Anthropic's case study on the company, GC AI's key measure in these evaluations is whether a lawyer can take a model's output and quickly turn it into a final answer.